Storage, reads, writes, key operations and any applicable network transfer show up on the cloud provider's bill, and the transfer portion can be influenced by Anthropic reaching the bucket from Anthropic's own regions. These are the expenses to plan for when running the Enterprise Frontier Safeguards beta on Claude Platform on AWS, since Anthropic itself doesn't charge for the feature.